Sam's team wanted Claude to work in Google Cloud as an existing service account, so he named it when making the connection. The token exchange settings were right, but Claude still reported `injection failed` with HTTP 502.

In Claude Tag's federated agent access, naming a service account adds a step after the exchange: impersonation, where the federated identity acts as that account. Google refuses this step unless the federated identity holds a role on the service account that allows this permission:

```
iam.serviceAccounts.getAccessToken
```

One role that includes it is `roles/iam.workloadIdentityUser`. Sam grants the federated identity such a role on the service account itself. The check applies only to connections that name a service account.